`sector-seeds.md`, a reference in the S&P Global funding-digest skill, removes acquired or closed companies from its seeds, the starter names for each sector. Shockwave Medical was acquired by Johnson & Johnson in May 2024 and is now a subsidiary with no independent funding rounds. BeReal became a subsidiary after Voodoo acquired it in June 2024. Convoy shut down operations in October 2023; its identifier still resolves and its historical rounds are available, but no new activity will appear.